However many times a memory has been rewritten, fetching it gives back one thing: its newest state. In Claude Managed Agents memory stores (public beta), a memory is a persisted text file, and `memories.retrieve` always answers with the current head. The older states are not lost, since versions (immutable snapshots, one per mutation) accumulate as long as the parent memory exists. Reading them takes the version endpoints, found in the Python SDK under `client.beta.memory_stores.memory_versions`.

```python
version = client.beta.memory_stores.memory_versions.retrieve(
    version_id, memory_store_id=store.id
)
print(version.content)
```